**AGENTS.md support across Claude Code platforms**

AGENTS.md support in Claude Code was extended in version 2.1.281 (September 23, 2026). That release made it also work on three cloud platforms, namely Amazon Bedrock, Google Vertex AI and Microsoft Foundry. It covered two further cases as well: connections through LLM gateways, and sessions that have telemetry disabled.